**Q: Claude gave one of my subagents a name and I never asked it to. What's that for?**

This can happen in a Claude Code session that you started with agent teams enabled. In such a session, Claude can name a subagent by passing a `name` parameter on the Agent tool call, and it may do this on its own without checking with you first.

The name makes the subagent addressable. After the subagent finishes, Claude can message it or resume it by that name.

Naming has a side effect in interactive sessions with agent teams enabled: a named subagent spawned from the main conversation launches as a teammate instead, unless the call is a fork or passes `isolation` on the call itself.